**Q: Can the Claude Models API tell me which context management strategies a model handles, or just whether it handles context management at all?**

It reports both. The `ContextManagementCapability` object in the Claude Models API carries an overall `supported` boolean, and it also has a separate field for each of three strategies:

- `clear_thinking_20251015`
- `clear_tool_uses_20250919`
- `compact_20260112`

Each strategy field says whether the model supports that strategy. Its value is either a `CapabilitySupport` object, which holds a single `supported` boolean, or null. Because any of the three can be null, code should check for null before it reads `supported` inside a strategy field.